A coworking directory scrapes venue pages and wants opening hours per weekday. In TypeScript, the developer modeled hours as an open record from any string to any string, and the extracted hours came back with nothing useful in them.

In a schema for Claude's structured outputs, a map, dictionary or record type lists no keys, which leaves Claude with none to fill. Every key of an object should be written out. Weekdays are known ahead of time, so a Zod object can name them:

```typescript
import { z } from "zod";
import { zodOutputFormat } from "@anthropic-ai/sdk/helpers/zod";

const HoursSchema = z.object({
  monday: z.string(),
  tuesday: z.string(),
  wednesday: z.string(),
  thursday: z.string(),
  friday: z.string()
});

const format = zodOutputFormat(HoursSchema);
```

The value `format` goes to `client.messages.parse()` as `output_config: { format }`. The rule holds in every SDK language, whether the open type is called a map, a dictionary or a record.